`:anthropic-cmek` is the ending that `userIdentity.principalId` has in AWS CloudTrail when Anthropic calls your customer-managed key. The same entries show `915198916910` as `userIdentity.accountId`. A customer-managed key is the optional encryption key that you create in your own key management service and attach to a workspace using Enterprise Frontier Safeguards (EFS), in beta on Claude Platform. These calls show up once the key takes effect, and there isn't one for each request.